A senior associate remembers a damaging admission from a deposition almost word for word and has a colleague's summary, but not the transcript. Can the line go into the brief in quotes? Under the brief-section-drafter skill in the litigation-legal plugin of Anthropic's claude-for-legal repository, it cannot. The skill's rule is that verbatim quotes from the record must be verbatim. Claude is told never to put quotation marks around words attributed to opposing counsel, a witness, the court or any record document unless the exact passage is in front of it and can be cited. Work done from memory or from a summary gets no quotation marks. The skill's reasoning is that an almost-right quote is worse than a paraphrase: it misrepresents the record, it is sanctionable if filed, and it will be caught.